A user's Google account or Apple Account is where their age information is managed for the purposes of the Claude mobile app's minimum age check. The app store on the device identifies a user as under 18 based on account information, and Claude uses that to enforce its minimum age of 18. Anthropic does not have access to this app store account information and cannot alter it.